Owen, who automates reports for a property manager, has a lead agent with its specialists attached, a cloud environment, and a list of uploaded lease files. Nothing connects these pieces yet, and he needs somewhere to send the first request.

The connecting piece in Claude Managed Agents (beta) is a session. It is created for the coordinator, the agent that runs the specialists, by giving the coordinator's ID and version, the environment ID and the files to mount. With the Anthropic Python SDK:

```python
session = client.beta.sessions.create(
    agent={"type": "agent", "id": coordinator.id, "version": coordinator.version},
    environment_id=env.id,
    resources=resources,
    title="Quarterly lease report",
    betas=["managed-agents-2026-04-01"],
)
```

Here `coordinator` comes from `client.beta.agents.create`, `env` comes from `client.beta.environments.create`, and `resources` holds entries shaped like `{"type": "file", "file_id": ..., "mount_path": ...}`. Owen then uses `session.id` to send the opening `user.message` event.